**Q: We run Claude Code self-hosted runners directly on a bare host. If the runner gets force-exited while our `post-session` hook is still archiving files, does the hook die?**

On a bare host where an init process adopts orphans, nothing signals the mid-run hook, so it finishes on its own. It runs unsupervised, though. Its timeout budget no longer applies, and writing to the closed log pipe can kill it with `SIGPIPE`. A hook that needs to survive a forced exit (a `SIGTERM` received while the runner is already draining) should redirect its own output to a file.

Don't count on this in containers where the runner is PID 1, or under systemd's default `KillMode=control-group`; there, treat a forced exit as fatal to the hook. Self-hosted environments are in public beta on Team and Enterprise plans.